A dense document can be tackled by talking about it with Claude aloud. Once the document has been added to the conversation, you ask spoken questions about its contents, its gaps and the points you would challenge, and Claude answers by speaking. The Claude feature that supports this keyboard-free way of questioning a document is voice mode.